Generated output, such as a log summary assembled at run time, has no file on disk to open, yet it can still be stored with the Claude Files API. In the Anthropic PHP SDK (version 0.43.0 or later, used without a beta header), the string is paired with a filename and a content type and then handed to the `file:` argument of `$client->files->upload()`. The helper that does this pairing is `FileParam::fromString()` in `Anthropic\Core\FileParam`.

```php
use Anthropic\Core\FileParam;

$content = "Jobs run: 42\nJobs failed: 3\n";
$file = $client->files->upload(
    file: FileParam::fromString($content, 'summary.txt', contentType: 'text/plain'),
);
```